To see custom and appended system prompts in OpenTelemetry traces from Claude Code, Anthropic's agentic coding tool, a user has to turn on an option that starts out off. Version 2.1.346 added it for terminal and SDK sessions under the name `OTEL_LOG_SYSTEM_PROMPTS`. Seeing which tools were offered to the model depends on a different option: since the same version, their names also appear on trace spans through `OTEL_LOG_TOOL_DETAILS`.